A URL that names `localhost` as its host, or that uses an IPv6 address in the host position, is refused as a destination for Anthropic's verdict requests. A host with both address families is acceptable, but Anthropic connects through its IPv4 address, so the host cannot lack one. This IPv4 requirement applies to every Inference hooks endpoint that a Claude Enterprise administrator configures for an AI security server.